# How Claude Code resolves a hook: the five stages

A hook in Claude Code is user-defined logic that runs automatically at a point in the session lifecycle. Following one `PreToolUse` hook, which fires before a tool call executes and can block it, shows how its parts cooperate.

**Stage 1: the event fires.** When Claude Code is about to run a Bash command, `PreToolUse` fires. A command hook receives the tool input as JSON on stdin:

```json
{ "tool_name": "Bash", "tool_input": { "command": "rm -rf /tmp/build" }, ... }
```

The shell command itself sits at `tool_input.command`.

**Stage 2: the matcher is checked.** The `matcher` of a hook group is compared with the tool name. The value `"Bash"` selects Bash tool calls and Monitor commands. Leaving the matcher out, or writing `"*"`, activates the group each time the event occurs.

**Stage 3: the `if` condition is checked.** Each handler may carry an optional `if`. With `"if": "Bash(rm *)"`, the handler spawns only for Bash subcommands matching `rm *`. A handler group with no `if` fields runs every handler.

**Stage 4: the handler runs.** A script that wants to stop the call prints a decision to stdout:

```json
{
  "hookSpecificOutput": {
    "hookEventName": "PreToolUse",
    "permissionDecision": "deny",
    "permissionDecisionReason": "Destructive command blocked by hook"
  }
}
```

**Stage 5: Claude Code acts.** It reads the JSON, blocks the tool call, and shows Claude the reason.

Stages 2 and 3 are gates. A miss at either one skips the hook, and the tool call proceeds.